An organization on a Claude Team or Enterprise plan may want its members to reach a connector's MCP server without each of them approving an OAuth consent screen. Once an administrator has done the setup, Claude can connect those users on its own, with no individual consent step. The connector feature that provides this is called Enterprise Managed Auth, abbreviated EMA.